**Worked example: a two-part RFQ through customer-inquiry-intake**

Suppose an estimator uploads a request for quotation (RFQ) for a bracket and a housing, due on different dates. The rules of the customer-inquiry-intake skill in the Claude for Manufacturing plugin would apply as follows.

**Structure.** The request is recorded as one inquiry with two line items, and each line keeps its own date. The customer wants the bracket priced at several quantity breaks and gives the housing quantity as a range. Both are captured as stated. Averaging them into a single number is never allowed.

**Bracket drawing.** One hole has no callout, but the drawing carries a general tolerance note. The skill counts applying that note as reading, so the tolerance is recorded with this field and a citation of the note:

```
reading_basis: general_note
```

**Housing drawing.** This file is an image with no dimensions in text. Claude is told to extract whatever is visible and mark the housing line for human review. No tolerance may be inferred from the picture.

**A possible disqualifier.** The housing's material field is blank, and one could argue that the part might need a material the plant cannot work. A hard disqualifier would normally stop intake, but one that is arguable only from a missing field is not a disqualifier under the skill's rules. It becomes a scoring input, and the sequence continues.

**A request for numbers.** The estimator then asks for rough machine hours and a price. The skill directs Claude to give no estimate and to explain that this step belongs to the `quote-build` skill, once the bid has been confirmed.